Every balance and position figure from a Schwab read should travel with its as-of time, according to the Claude for Financial Advisors plugin. If a figure lacks one, Claude must state that it is missing, and substituting today's date is forbidden. Just one of Schwab's balance tools supplies this Eastern Time value, so the plugin requires it even for a single account: `schwab-as-list-balances`.